**Q: Our people use the same connectors in Claude chat, in Claude Code and inside Excel. I'd love to see where each connector actually gets used. Is that several API calls?**

One call covers it. Every row from the Claude API's beta Get Connector Usage endpoint (`GET /v1/organizations/analytics/connectors`) breaks a connector's activity out by surface:

- `chat_metrics` for Claude.ai
- `claude_code_metrics` for Claude Code
- `cowork_metrics` for Cowork
- `office_metrics` for Office Agent

The Office Agent object is split again by Office product into `excel`, `outlook`, `powerpoint` and `word`, so your Excel activity sits at `office_metrics.excel`. You need a Claude Enterprise plan and an API key with the `read:analytics` scope.